A bug-hunting service has to scan a codebase too large for a model to hold at once. On Claude Platform, work larger than one context window should be split into parts, with one session or one subagent per part. Subagents are worker agents called by an orchestrator agent, configured through multiagent orchestration in Claude Managed Agents, each with its own model.

Anthropic's internal defect-search benchmark compared the options. Claude Opus 5.5 orchestrating Claude Sonnet 5.5 subagents cost about a third less than one Claude Opus 5.5 session per part at its default effort, and scored about the same. Putting Claude Fable 5.2 in the orchestrator seat in place of Claude Opus 5.5 cost 19% more and also scored about the same. On those numbers, the service would start its trial with Opus 5.5 directing one Sonnet 5.5 subagent per part of the codebase.